**Reference: Tool Names in Picsart Media Studio**

Picsart Media Studio is a video and image plugin in the Claude marketplace on claude.com. The tools on its listing all begin with the prefix `picsart_media_`. The groups below are a study aid based on the wording of the names.

**Names built on "apply"**

```
picsart_media_apply_effect
picsart_media_apply_gradient
picsart_media_apply_look
picsart_media_apply_motion_preset
picsart_media_apply_scene_template
picsart_media_apply_text_animation
```

Six listed tools share this verb. They differ in the final part of the name: effect, gradient, look, motion preset, scene template and text animation.

**Names that mention Drive, export or jobs**

```
picsart_media_drive_list
picsart_media_drive_save
picsart_media_export
picsart_media_job_status
```

Two of these four carry the word "drive," and the other two name export and job status.

**Names about analyzing, describing and layouts**

```
picsart_media_analyze_audio
picsart_media_describe_video
picsart_media_describe_scene_template
picsart_media_contact_sheet
picsart_media_diff_layouts
picsart_media_layout_lint
```

Audio appears with "analyze," while video and scene templates appear with "describe." Layouts are named in two tools, and one tool names a contact sheet.

**Names about imports, fonts and lookups**

```
picsart_media_import_figma_paint
picsart_media_import_svg_path
picsart_media_discover_fonts
picsart_media_list_fonts
picsart_media_expand_scene_ref
picsart_media_get_capabilities
picsart_media_get_recipe
picsart_media_get_scene_schema
```

This group holds two "import" tools, one naming Figma paint and one naming an SVG path. It also has two font tools, three "get" tools for capabilities, recipe and scene schema, and one tool whose name begins with "expand" after the prefix.

Taken together, the four groups cover 24 tool names: six, four, six and eight.